**Argo CD installs of an MCP tunnel: own steps and borrowed ones**

Argo CD has three steps of its own for changing a Claude Enterprise MCP tunnel. Edit the values in the Application, start a manual sync, and watch the rollout:

```bash
kubectl -n mcp-tunnel rollout status deployment/mcp-tunnel
kubectl -n mcp-tunnel get pods -l app.kubernetes.io/component=gateway
```

Where a task gives no Argo CD instructions, the Helm ones apply. That fallback also covers `kubectl apply` installs, Kustomize included.